**Worked Example: From Contact File to Tested Newsletter**

Suppose a small shop has a contact file, wants to announce a new product line by email, and cannot decide between two subject lines. The shop uses Mailchimp Skills – Automations.app, a plugin listed in the Claude marketplace, and three of its skills fit this job.

**Step 1: Prepare the contacts.** The owner supplies a sanitized CSV file to `mailchimp-contact-import-qa`, the skill that prepares a Mailchimp contact import or cleanup. According to the plugin's listing, it validates field mappings, consent provenance, suppression records, duplicates and safe defaults.

**Step 2: Draft the email.** With the contacts prepared, the owner asks `mailchimp-campaign-drafts` for a launch email. The skill also handles newsletters and promotional emails. What comes back is a subject line, preview text, the body and a send-ready review checklist. Nothing has gone out at this point, because the skill does not send.

**Step 3: Design the experiment.** To settle the choice of subject line, the owner uses `mailchimp-ab-testing`, which can design a Mailchimp A/B or multivariate email experiment. An A/B experiment compares two versions, which suits two candidate subject lines.

**Step 4: Read the result.** The same testing skill interprets the outcome. If the shop's sample is small or its open counts are noisy, the skill is designed not to overreact to them.